Suppose a Claude for Government user belongs to two synced directory groups whose rules point at different organizations. The rule higher in the list decides, because evaluation runs top to bottom and stops at the first match. This first-match ordering governs provisioning rules, which run when the directory creates or updates a user through SCIM, and also sign-in rules, which run at each sign-in. A tenant administrator can't create a second provisioning rule for the same group or a second sign-in rule for the same condition.